**`audience` in an Okta federation rule**

`audience` is a field in the `match` block of a Workload Identity Federation rule for the Claude API. Set it to the audience configured on the Okta custom authorization server, which is `https://api.anthropic.com`. With the audience pinned, Anthropic rejects Okta tokens that were issued for some other audience.

```json
"match": {
  "subject_prefix": "0oa1b2c3d4e5f6g7h8i9",
  "audience": "https://api.anthropic.com"
}
```